Two engineers on the same product team need the same traffic rules applied in different places. Henrik works from the command line and a configuration file, while Lucía writes the service itself in Rust and wants to set things up from code. They are unsure whether one guide can serve them both.

The ngrok-surfaces skill, included in the Ngrok Agent Skills plugin from the Claude marketplace, covers this. It explains how to apply an ngrok endpoint and Traffic Policy on whichever surface the user is actually working in, a surface being the place where ngrok gets configured. Henrik's case is the agent CLI and `ngrok.yml`. Lucía's case is the ngrok SDKs, and the skill includes those for Go, JavaScript, Python and Rust. A teammate writing Python, Go or JavaScript would find their language covered by the same skill.